Seating charts on theater websites are the trouble spot for a group-outing planner. Its developer wants Claude to be able to run JavaScript while browsing them, without touching any other browsing ability, and wants the tool definitions cached.

The browser use tool's entry in a Messages API request has a `configs` object for this. The tool is a client toolset, one entry declaring many member tools, and each key in `configs` is a member name. Naming `javascript_exec` with `enabled` set to `true` turns that member on, and omitted members keep their defaults.

```json
{
  "type": "browser_toolset_20260801",
  "configs": { "javascript_exec": { "enabled": true } },
  "cache_control": { "type": "ephemeral" }
}
```

The `cache_control` marker, which sets a prompt-cache breakpoint, belongs on the entry only and never inside a member. It should be left off an entry whose members use `defer_loading`.